**Q: For a monthly report, should I call the project analytics endpoint once per day and add everything up?**

No. Adding up daily distinct counts can double-count. On Get Project Usage (`GET /v1/organizations/analytics/projects`, Claude API beta, Claude Enterprise plan, `read:analytics` key), send `starting_date` in place of `date`. It's an inclusive UTC date in YYYY-MM-DD format, no earlier than 2026-01-01, and it enables rollup mode: one row per entity, aggregated over the whole range.

Addable counters are summed across days. A distinct count is never summed where that could double-count. Depending on the field, it is recomputed exactly over the window, approximate with typical error under 2%, null, or, for creation-event counts, a per-day sum that is itself exact. Each field's description says which applies.

```bash
curl -G https://api.anthropic.com/v1/organizations/analytics/projects \
    -d 'starting_date=2026-03-01' -d 'ending_date=2026-04-01' \
    -H 'anthropic-version: 2026-10-21' \
    -H "Authorization: Bearer $ANTHROPIC_API_KEY"
```